The launch-your-agent skill, which builds agents on Claude Managed Agents from inside Claude Code, has no spend-limit step. Its only quiet cost default is the iteration bound that it sets on the Outcome kickoff:

```
max_iterations: 3
```

The skill mentions to the founder that runs cost cents, and it requires nothing to be done in the Console for cost control.